# Rollout plan: where to enable `fallbacks` for Claude Fable 5.2, and what it costs

A server-side refusal fallback is a beta feature of the Claude API. When Claude Fable 5.2 (`claude-fable-5-2`) declines a request on policy grounds, the API runs that request again on a fallback model without a second call from the client. The recommended default is to include it, but a shared request builder has to add it per route.

| Route | Send `fallbacks`? |
| --- | --- |
| Messages API at `https://api.anthropic.com/v1/messages` | Yes, by default |
| Batches API | No; the parameter is rejected |
| Amazon Bedrock | No; unavailable |
| Vertex AI | No; unavailable |
| Microsoft Foundry | No; unavailable |
| Claude Platform on AWS | Not listed in Anthropic's documentation |

**What to add on the supported route.** One body field and one header:

```
"fallbacks": [{"model": "claude-opus-4-8"}]
anthropic-beta: server-side-fallback-2026-07-01
```

**Matching the header to the form.**

| Form of the parameter | Accepted `anthropic-beta` values |
| --- | --- |
| Array, `[{"model": ...}]` | `server-side-fallback-2026-06-01` or `server-side-fallback-2026-07-01` |
| Scalar, `"default"` | `server-side-fallback-2026-07-01` only |

A `server-side-fallback-*` value with any other suffix makes the request fail with a 400.

**Cost.** A rescued request can carry two charges. If Claude Fable 5.2 declines partway through the stream, that decline is billed at normal rates. The rescue is then billed at the rates of the fallback model, which is Claude Opus 4.8 in the example above. Declines that occur before any output are covered in [How refusals are billed](https://platform.claude.com/docs/en/build-with-claude/refusals-and-fallback#how-refusals-are-billed).